**What is sent after safeguards pause a chat**

No safety feedback goes to Anthropic from the Claude Science desktop app unless a member decides to send it. If they do, they get a reminder first, and the submission holds a copy of the conversation, stripped of email addresses and known credential formats, plus any comment they add. Organizations that have HIPAA compliance or customer-managed encryption keys are excluded, as feedback from them isn't accepted. The place to submit it is the **Chat paused** card, shown once Claude's safeguards have paused the chat.